Customers bring a broad variety of questions to a support chat, so Claude needs room to adapt to whatever arrives. Claude also needs to be told enough about its job and its setting for its answers to be appropriate. Neither need can be dropped when using Claude for customer service. Meeting both, with sufficient guidance and context on one side and sufficient flexibility on the other, is the aim of building a strong prompt for the support agent.